MCP tunnels in Claude Enterprise bring a private Model Context Protocol (MCP) server within reach of the organization members who use claude.ai. The server remains inside your private network, and the tunnel is Claude's path to it. In this product the feature is available, unlike on Claude Platform, where it is a research preview. To get access, ask your Anthropic account team.